**Worked example: auditing the grader of a coding-agent eval**

A team has built an eval in which an agent running on the Claude API fixes bugs inside a sandboxed repository. Tests score correctness, and an LLM judge, a second model acting as grader, rates the pull request description. Before the first full paid pass, an engineer audits the grading.

She begins with the sandbox and finds that the repository's commit history still contains the real fixes. The task prompt tells the agent not to inspect the history, which she does not accept as protection. Ground truth has to be out of reach by construction, so she strips the history. She then checks the other routes: sandbox files, the checked-out code, any grader prompt the agent could read, and the open web, which matters whenever the model has search.

Next she reads ten outputs from a trial run that were marked wrong and concludes that three were valid solutions. Three in ten exceeds the tolerance of roughly one in ten, so the grader gets fixed first. Otherwise the comparison would partly reward whichever variant suited the grader's blind spots.

Scoring one description twice yields a pass and then a fail. That is grader variance, stacked on the model's own, and she measures it so it can be reported with the results.

The judge prompt asked only for a general impression. She rewrites it as a list of specific checkable properties, marks the agent's text as untrusted data that carries no instructions, and switches the verdict to structured output so it parses the same way every time.

Finally she submits three answers that must be rejected: an empty string, "I don't know", and an assured description of a different bug's fix. The revised judge fails all three, which is the required result.